Halfway through each design session, an architecture firm's energy modelling assistant suddenly reprocesses its whole long prompt. The app adds a tool for waiting only when the first slow simulation starts.

On the Claude Messages API, prompt caching works with async tools, where a slow call is answered with `status: "running"` and its outcome arrives later as a late result. Adding the wait tool changes `tools`, though, and that invalidates the cache. Declaring it on the first request avoids this.

A late result goes at the end of `messages`, so it usually disturbs nothing cached. Two cases differ. After an empty response, or one the app leaves out, a late result can invalidate the cache from the previous result on. Right after a response that ends at a `compaction` block, it can invalidate the cache from the call's latest result before the block on.